**I'm brand new to the Claude API. Can I start making calls and settle up afterward? And do I need a separate balance for Claude Code?**

On prepaid billing, the order is the other way around: you buy usage credits in the Claude Console before you use the Claude API. As you make requests, those credits are applied to your usage according to Anthropic's current pricing.

You don't need a second balance for Claude Code when you use it through your Console account. Purchased credits cover three things: API access, playground usage, and Claude Code. One purchase can therefore fund a script that calls the API, some prompt experiments in the playground, and a Claude Code session.